A community manager at a small game studio was drafting behavior rules for her team's public mod repository. She came across the rules in Anthropic's GitHub repository anthropics/claude-code-playground, a playground of Claude Code setups, skills and demos from Anthropic DevRel. She wondered whether the team had written them from scratch or drawn on a shared text that she could read herself.

The repository's file CODE_OF_CONDUCT.md answers this under its Attribution heading. The document, titled "Contributor Covenant Code of Conduct," is adapted from the Contributor Covenant, specifically version 2.1. That version is available at https://www.contributor-covenant.org/version/2/1/code_of_conduct.html, and the Contributor Covenant's homepage is https://www.contributor-covenant.org. Because the playground's text is an adaptation, she could open version 2.1 at that address and compare it with the wording that anthropics/claude-code-playground uses.